**I'm new to Zoom OAuth and my tool has to manage Zoom Phone provision templates from start to finish. What do I need to ask for?**

There are five provision template endpoints and five matching scopes, according to the granular scopes reference in the Zoom plugin for Claude (anthropics/knowledge-work-plugins). Listing templates uses `phone:read:list_provision_templates`, which is plural. The other four use the singular resource name: `phone:read:provision_template` to get one, `phone:write:provision_template` to add one, `phone:update:provision_template` to update one, and `phone:delete:provision_template` to delete one. Every one of these is listed only with an `:admin` or `:master` ending, for example `phone:write:provision_template:admin` or `phone:write:provision_template:master`. None of the five has an unsuffixed version in the reference.